**Q: Turning on dynamic workflows for my Claude Managed Agents agent returns a 400. It has a custom tool called `ant__lookup`. Related?**

Yes. The `ant__` prefix is reserved in Managed Agents (beta). If an agent has a custom tool whose name starts with `ant__`, an update fails with a 400 error until you send `tools` without that name. Rename or remove the tool in the same update that turns on dynamic workflows, the `workflows` setting that lets the agent run many agents in the background.

Check your listed agents too. A new session is refused with a 400 error if its agent, or an agent in `subagents.predefined_agents` or `workflows.predefined_agents`, has such a tool. Dynamic workflows use the `multiagent_20261001` type, which Amazon Bedrock doesn't offer.